**Q: Will Claude's analytics chat tell me whether our usage numbers are healthy or whether we're overspending?**

It won't give that verdict. In analytics chat, available on the Enterprise plan, the chart renders inline and serves as the answer. Claude's summary below it calls out the direction and magnitude of change, for example "spend dropped roughly 40% starting March 12." Claude doesn't judge whether a number is good or bad for your organization.

What you can do is ask for a comparison against a prior period. After a chart appears, a follow-up like "now compare that to last month" gives you a baseline from your own organization's data to weigh the number against.